Summ's connector on the Claude marketplace gives an AI assistant access to a user's account at Summ, a service that builds crypto tax reports from exchange, wallet and blockchain history. Among the tools (named operations for the assistant) in its listing, these six deal with connecting sources and accounts:

```
connect_exchange
connect_wallet
find_integration
get_account_import_url
get_import_instructions
get_accounts
```